**My exported spend report looks far too low, and today's usage isn't in it at all. I assumed it was live and covered everything.**

It isn't live, and it doesn't always cover everything. Spend data in Claude Team and Enterprise analytics refreshes daily and runs one day behind, so today's activity won't be in the file yet. Coverage depends on the plan. For a usage-based Enterprise plan, the export captures the organization's full usage. For a seat-based Enterprise plan with usage credits enabled, it reflects only the spend that goes beyond your seat allotment. If you're seat-based, a low total most likely means that usage within the allotment was left out by design.